**Which roles let someone create a Claude API key that's confined to one particular workspace?**

Three workspace roles do: Workspace Developer, Workspace Limited Developer, and Workspace Admin. Holding any of them in a workspace lets you create two kinds of Developer API key there: a personal key scoped to that workspace, and a legacy workspace key. Organization admins qualify everywhere, because they have the Workspace Admin role in every workspace. Organization developers who are members of the workspace can also create personal keys scoped to it. Service account keys follow a different rule on Claude Platform, since only organization admins can create them. An organization admin can also turn off key creation on the Security page of the Claude Console.